**Can our agency just start using the Claude Code CLI with Claude for Government, or is there a sign-up step?**

There is a step first. Within Claude for Government, the Claude Code command-line tool is in early access. The way to request access for your agency is to contact your Anthropic representative.

The technical rollout is separate work. IT administrators install Claude Code on agency devices and connect it to Claude for Government through managed settings on macOS, Windows, or Linux. A tenant administrator or organization owner also has to turn on the **Claude Code** switch under Product availability on the **Config** page, because that switch is off by default.